An engineering manager named Owen is forecasting API spending for a tool that builds formatted spreadsheets for a brewery's sales team. Someone told him token use would fall by 98%, and he is about to put that into the forecast for every call.

That figure concerns Claude Skills, a beta feature that packages instructions, code and resources, and it needs a caveat. The Claude Cookbook Skills tutorial of October 14, 2025, whose examples run on `claude-sonnet-4-6`, estimates about 8,000 tokens to explain all Excel features upfront without Skills. With the `xlsx` Skill, the initial overhead is only the metadata (name and description), and about 5,000 tokens load when the Skill is invoked.

The 98% saving therefore covers the initial context alone. For calls that really produce a workbook, Owen should budget roughly 5,000 tokens for the full instructions.